`content_sha256` is a read-only attribute of the `anthropic_beta_bedrock_memory` resource in the Anthropic Terraform provider. It is the SHA-256 digest of the memory's UTF-8 `content` bytes, written as 64 lowercase hex characters. The server applies no normalization to the content, so a client can compute the same hash locally. The local hash can serve for staleness checks and as the value for a `content_sha256` precondition on update.